**Authentication for Add Workspace To Service Account**

Add Workspace To Service Account, the beta Claude API endpoint at `POST /v1/organizations/service_accounts/{service_account_id}/workspaces`, requires an OAuth access token that carries the `org:admin` scope. There are two ways to get such a token. One is to log in with this command:

```bash
ant auth login --scope org:admin
```

The other is a workload identity federation (WIF) rule. The endpoint does not accept Admin API keys, so a script that holds only an Admin API key cannot use it to add a service account to a workspace.